# Worked example: a mod that is missing from a `claude -p` run

Priya is writing a Claude Code mod in `./first-mod`. A mod is loaded through its hooks module, and she wants to see it work in a non-interactive run. The run finishes, but nothing from her mod shows up.

She begins with the files, which she can check without a session:

```shell
claude plugin validate ./first-mod
```

A bad manifest or an unreadable module would be caught here. Neither is reported, so she turns to the run itself.

For `claude -p` with `--plugin-dir` in the default text output format, Claude Code sends its report about a mod problem to stderr. Her script had been discarding stderr, so she saves it to a file:

```shell
claude -p "Summarize this repo" --bare --plugin-dir ./first-mod 2> stderr.txt
```

The file contains a line that opens with her mod's name and says `hooks module not loaded`. That wording means Claude Code refused the hooks module. The message lands on stderr because a non-interactive run has no transcript to show it in.

The refusal reason is whatever follows `not loaded:`. In her case it is `installed plugins that are not managed load no hooks module in this mode (--bare)`, which means Claude Code was started with `--bare`. The flag is visible in her own command, so she drops it and runs again.

Had stderr been empty, one place would still need checking. In a `claude -p` run, a refusal by another mod is recorded in the debug log and not on stderr.